A freelance web designer has just relaunched a client's bakery site. Two days later the owner forwards an email from a customer who clicked a link and got a 404 error, the message that a page was not found. The designer wonders which part of his link-checking add-on for Claude applies, and at what point.

The Broken Link Checker plugin in the Claude marketplace includes a component called `broken-link-checker`. Its description says to use it before checking a website or a page for broken links, dead links, 404 errors or missing images, so it comes ahead of the check itself. The description gives example occasions: after a move or a relaunch, or when a visitor or a search tool reported dead links. The bakery matches two of these, since the site was relaunched and a visitor reported a dead link.